A furniture retailer has created a workspace for its shopping assistant and wants proof that data is landing in its own Amazon S3 bucket before customers start chatting. The team uses Enterprise Frontier Safeguards (EFS), a beta feature, on Claude Platform on AWS, and the final part of EFS setup is this check.

Send test requests containing no sensitive data to the workspace, then look in the bucket selected under **Sealed Safety Data storage**. That setting controls where Anthropic sends Sealed Safety Data: prompts, responses, and model reasoning, encrypted in Anthropic's format. New objects appear under `slab/` or `safeguards-data/slab/` once the bucket selection takes effect. The team can't read those objects, so their arrival is the signal to watch for. Harmless test content matters because, until the selection takes effect, the data might go to Anthropic-managed storage.